**Q: What coordinate system do clicks use in the browser toolset? I was planning to take full-page screenshots and let the SDK downscale them.**

Both parts of that plan need to change. The beta browser toolset (`browser_toolset_20260801`) in the Anthropic TypeScript SDK expresses coordinates in viewport pixels, framed by a screenshot of the full viewport. Your driver should capture the viewport rather than the full page, at device scale factor 1. If you capture differently, you have to scale the coordinates yourself.

The SDK never resizes an image, and the API rejects any image that exceeds the model's image limits, so the size of each screenshot is your driver's responsibility.